**Syncing Claude Tag settings from version control**

Syncing settings from version control is the Claude Tag workflow for checking Slack channels against configuration that your organization keeps itself. It is separate from a settings audit, which reports the values that apply in each channel, the level each comes from, and where Bundles (named sets of access) are attached. When a maintained configuration is the yardstick, choose the sync. The Claude Tag API is in beta and is available only to Claude Enterprise organizations.